Tool use gives Claude real-time information, meaning current data that wasn't available during its training. Claude requests the data, the application's server fetches it, and Claude uses it in the reply. A related benefit is dynamic responses: the answers Claude provides are based on the most up-to-date information available instead of on training data alone.